At 4 a.m., when nobody at an orchestra's office was working, the screening server logged an incoming request roughly every minute until it came back to health. The developer wonders who was sending them.

Anthropic was. The orchestra uses Inference hooks, a Claude Enterprise feature, and its circuit breaker had tripped after sustained failures of the AI security server. Beginning 3 minutes after a trip, Anthropic sends the server a background test request, at most about once per minute, with no user request involved. A valid verdict of either kind, allow or deny, resets the breaker and resumes enforcement. Anything else leaves it tripped, and the tests keep coming.

She doesn't need to do anything to enable this, but it works only while the Inference hooks settings remain unchanged since the trip. After any edit, the reset has to be done by turning **Enforce verdicts** back on.